**Q: Can Claude keep our /on-brand skill current without someone filing a ticket for each guideline change?**

Yes, with a scheduled task in Claude Cowork. Ask Claude to set one up, or open Scheduled in the sidebar. For example:

```
Set up a scheduled task for Mondays at 9am: re-read Brand / System-Source and the Figma library and rebuild /on-brand, then give me a short changelog of what the skill now enforces differently.
```

Each Monday at 9am, the task re-reads the guidelines folder and the Figma library, drafts an update to /on-brand, and gives you a short changelog. Because this task uses a folder on your computer, keep the computer on and awake with the Claude desktop app open.